**Researching while your own tabs stay put**

An event planner keeps thirty tabs open for a wedding next month, and she wants Claude to check caterers' websites without disturbing any of them. The built-in browser in Claude Desktop suits this, because it lets her hand off the web part of a task while her own tabs stay hers. It opens beside her conversation, and she can watch Claude visit pages, click, and fill in forms there.

If she signs in to a caterer's booking account in the built-in browser, that account stays available for future tasks, so she should choose her sign-ins with care. The built-in browser comes with Claude Desktop for macOS, Windows, and Linux (beta), on Pro, Max, Ultra, Team, and Enterprise plans, unless an organization's owner has turned it off.